To get the first words of a streamed Claude answer to arrive earlier while using thinking, a developer can stop the Claude API from sending thinking text at the front of the stream. With nothing from Claude's pre-answer reasoning transmitted first, the reply itself can begin sooner. The way to do this is to set the thinking `display` value to `"omitted"`. It makes a stream faster to start but no cheaper.